`server/discover` is convenient for presenting server information in a Model Context Protocol (MCP) client. Under specification version 2026-07-28, one request returns the server's identity, capabilities and supported protocol versions. A client can therefore show which capabilities a server supports from that single response instead of probing with separate `tools/list`, `prompts/list` and `resources/list` requests. The call remains optional, and a client can use the server without making it.